# Test Plan: Keeping a Multi-Turn Claude API Agent Cacheable

This plan checks the function that builds requests for a conversational agent using Claude API prompt caching. The tests inspect the built `tools`, `system` and `messages` values. A *breakpoint* below is a `cache_control` marker.

**Test 1: same inputs, same bytes.** Build the request twice and compare the serialized content. *Rationale:* the cache key comes from the exact bytes of the rendered prompt up to each breakpoint. A mismatch as small as two swapped JSON keys invalidates all breakpoints located at or beyond the first differing byte.

**Test 2: the tool list holds steady across turns.** Build turn 1 and turn 2 and assert that `tools` is unchanged. *Rationale:* rendering proceeds from `tools` to `system` to `messages`. A tool that is added, dropped or swapped alters the prefix ahead of the other two parts, which invalidates breakpoints in the system prompt and in the conversation alike.

**Test 3: the latest turn carries a breakpoint.** After a user turn is appended, assert that the builder has done the equivalent of this:

```json
messages[-1].content[-1].cache_control = {"type": "ephemeral"}
```

*Rationale:* a marker on the last content block of the most recently appended turn lets each subsequent request reuse the whole prior conversation as its prefix.

**Test 4: history is only extended.** Assert that the content of earlier turns in the turn 3 request equals what the turn 2 request sent. *Rationale:* breakpoints from previous turns continue to serve as read points, which is how hits add up while the conversation grows. A rewritten early turn introduces a byte difference and invalidates the breakpoints from that position onward.